**Local session records map one-to-one to client session IDs**

A local session record in the Compliance API (Claude Enterprise, for work on users' machines) corresponds to exactly one client session ID. Opening a new conversation in the client starts another record, and clearing the context does too. Claude Science adds a further case: a conversation that continues across some app updates appears as two sessions. A single user's task can thus be spread over several records, and this is expected behavior.